**Q: CAISey asked which household was meant, and one entry on its list was clearly the client. What is Claude supposed to send back, and isn't it deciding who the client is at that point?**

When exactly one household listed by CAISey, CAIS's assistant, matches, the CAISey rules in Anthropic's Claude for Financial Advisors plugin tell Claude to reply once, in the same thread, with that name as CAISey listed it and nothing more, for example "The Vasquez Household." CAISey then answers the question first asked. The file `ask-caisey.md` says this is not resolving identity. The household is the one Claude was handed, and the reply only tells CAISey which of its records carries that name.